**A coworker sent me this line. What does each part do before I run it?**

```sh
ant auth login --profile admin --admin --base-url https://api.anthropic.com
```

It's a privileged login for the Anthropic CLI, and it needs `ant` 1.39.0 or later. `--profile admin` names the profile that holds the credential and makes it the active one. `--admin` adds the `org:admin` OAuth scope, used for organization-administration endpoints, to the scopes a login already requests, so your other commands keep working. The exception is a profile that already stores `org:admin` alone. `--base-url https://api.anthropic.com` keeps the login away from any proxy or gateway named in your `ANTHROPIC_BASE_URL` variable. The server grants `org:admin` only if your role has it.